**Q: I'm fairly new to all this. Before I try the assistant-ui × Claude Managed Agents quickstart, what versions do I need installed? My machine has Node 20, which I assume is fine.**

Node 20 is too old. The quickstart (`managed-agents/assistant-ui` in the anthropics/claude-quickstarts repository) needs Node 22 or later. It also sets minimum versions for two packages:

- `@anthropic-ai/sdk`, the Anthropic SDK, at 1.0 or later.
- `@assistant-ui/react` at 0.14.27 or later.

The assistant-ui minimum exists for specific reasons: the app relies on the `defineToolkit`/`Tools` API and on approvals on `useExternalStoreRuntime`. Upgrade Node first, then confirm that both packages meet those minimums.